Guessing at payload sizes has cost the maker of a dog-training chat app an evening. He plans to send Claude API traces with conversation text to Honeycomb and doesn't know how much content per span it will take.

The Claude Console can settle that when he adds an OpenTelemetry destination. If he selects a partner platform as the **Provider**, the Console sets a span content limit that the chosen platform accepts. Honeycomb is one such partner, as are Datadog, Grafana Cloud, and Langfuse.

The limit matters for Full content, the mode in which spans (steps in a trace) include model prompts and responses. The general default is 0.75 MB per span, and content over the limit is shortened and marked with `anthropic.content.truncated` set to `true`. Should a proxy in front of the platform reject large requests, he can lower **Maximum content size in MB** under **Advanced** in the **Traces** section.